**Worked example: choosing, correcting and extending a task budget**

A team runs a coding agent on Claude Opus 5.6 through the Messages API and adopts task budgets (beta header `task-budgets-2026-03-13`), which give the model an advisory token allowance for a full agentic loop.

Their first attempt sets `total` to 20,000 for a multihour coding task. The model returns a partial result early. A clearly insufficient budget can cause this on Claude Opus 5.6, and can also lead it to decline or narrow the task, so the team raises the budget before touching other parameters.

To find a number, they remove `task_budget` and run a representative sample. One task has three requests with `usage.output_tokens` of 5,000, 4,000 and 6,000, plus appended tool results of 2,800 and 1,200 tokens. Its total is 15,000 + 4,000 = 19,000. Suppose that the 99th percentile over all sampled tasks is 128,000. They start there and plan to adjust in either direction after observing behavior:

```python
output_config = {
    "effort": "high",
    "task_budget": {"type": "tokens", "total": 128000},
}
```

Midway through one run, the user requests additional work. The next request carries a different value in the top-level `output_config`:

```python
output_config = {
    "effort": "high",
    "task_budget": {"type": "tokens", "total": 200000},
}
```

Prompt cache entries created under 128,000 no longer match, because the budget is rendered into the prompt. The Python names shown here become `taskBudget` in `outputConfig` for Java and PHP, and `TaskBudget` in `OutputConfig` for C# and Go. The total is `taskBudget.total` in the first pair and `TaskBudget.Total` in the second.